**The Tella plugin only trims out flubs and does cuts, right?**

No, it covers more than that. The Tella plugin in the Claude marketplace, which lets you edit Tella videos with Claude, does add skills for removing mistakes and for auto cuts, but its listing names several others. It has skills for layouts and for Shorts, for planning videos, and for launch and changelog videos. It also includes skills for titles, callouts, transitions and camera moves. Alongside those skills, the plugin connects the Tella MCP server.